An associate reviewing a draft earnings preview wants to see which basic company facts it was built on, such as the quarter label and the size of the company. With the `earnings-preview-single` skill from the S&P Global plugin (anthropics/financial-services), those facts sit in one file. At the end of Phase 1, the skill has Claude immediately write `/tmp/earnings-preview/company-info.txt`:

```
TICKER: [ticker]
COMPANY: [full name]
INDUSTRY: [industry]
MARKET_CAP: [value] (as of [date])
NEXT_EARNINGS_DATE: [date]
NEXT_EARNINGS_QUARTER: [Q# FY#### exactly as returned by API]
BUSINESS_DESCRIPTION: [2-3 sentence summary]
```

Market cap carries its as-of date, and the quarter is recorded exactly as the API returned it. The skill requires writing such files right after tool calls to protect the data from context window compression, and it treats the files as the single source of truth for the report.